`MessageCreateParamsNonStreaming`, imported from `anthropic.types.message_create_params` in the Anthropic Python SDK, holds the Messages API parameters for one batched request. It becomes the `params` argument of `Request`, imported from `anthropic.types.messages.batch_create_params`, which adds the request's unique `custom_id`. A list of `Request` objects goes to `client.messages.batches.create` to start a Message Batch for asynchronous processing.

```python
import anthropic
from anthropic.types.message_create_params import MessageCreateParamsNonStreaming
from anthropic.types.messages.batch_create_params import Request

client = anthropic.Anthropic()

message_batch = client.messages.batches.create(
    requests=[
        Request(
            custom_id="my-second-request",
            params=MessageCreateParamsNonStreaming(
                model="claude-opus-5-6",
                max_tokens=1024,
                messages=[{"role": "user", "content": "Hi again, friend"}],
            ),
        ),
    ]
)
```